# Questions about the environment selector in Claude Desktop's Code tab

The environment selector in the Code tab of Claude Desktop is the control that determines where Claude runs.

**What does the gear icon on my computer's entry do?**
It opens the local environment editor, a form for environment variables. Hover over the first entry under **Local** if the selector is below the prompt box, or over **Local** if it is above. The gear on a saved environment doesn't open this editor. With the selector below the box, a missing gear means the editor is unavailable and variables have to be set another way.

**How do I manage cloud environments?**
Add one through the **New environment** dialog, choosing **Cloud** if it asks where the environment runs. For an environment you own, hovering over it and clicking the gear lets you edit or archive it.

**Does closing the app end a cloud session?**
No, it keeps running in the background. Compute isn't billed separately; usage counts toward your subscription plan limits.

**Why is my computer's entry gray?**
The tooltip **Disabled by your organization** means an administrator turned off local sessions. The WSL entry on Windows grays out likewise, though its availability on managed devices is governed separately.

**What happens to my local work when local sessions are off?**
Attempting to continue an existing local session shows a message that local sessions aren't available on this device. Saved local environments fail with `Couldn’t switch environments: the Local environment isn’t available anymore.` New sessions default to the first SSH connection when one is configured. Switch to SSH or cloud, or contact your IT team.